**Troubleshooting research work with AI: where AI Fluency for Scientists helps**

Each entry pairs a complaint with the part of the Claude Academy course AI Fluency for Scientists (beta) that addresses it.

**"The answers are generic."**
AIs tend to respond generically unless they have context about your work. "Give AI the context and goals it needs" shows what an AI must know to be helpful and how to make that context persist between sessions. You finish with an AI that already knows your research, methods and goals, and five experiments to try with it.

**"It saves me time only while I sit with it."**
That follows from how chat works: you direct every step. "Learn to work agentically" teaches how to hand over a whole workflow and how to know whether the result deserves trust. Its products are a tested skill that does part of your work the way you would and an agent that reports on your field every week.

**"I want better results without giving up my decisions."**
How you work with an AI affects the outcome as much as what you ask for. "Build good habits for working with AI" covers seven habits that apply to any task and any AI tool, and they leave the thinking and the decisions with you.

**"A new model came out, and I can't tell whether it helps me."**
Public scores say little about your own work. In "Set benchmarks for the progress that matters to you," you build your own benchmark, which tells you in minutes whether a new model is better at your tasks, and you decide in advance what you will do when it is.